Claude for Excel, PowerPoint, and Word reads a Microsoft Purview sensitivity label from the document on the user's device. Under sensitivity label blocking, available on Enterprise plans, it checks labels in the document that is open and in the current Office formats and PDF files that the user attaches. If the user applies a label while the task pane is open, the label takes effect when they return to the pane or reload it.